An IT administrator at a logistics company notices that engineers keep adding their own automatic scripts to Claude Code, and he wants only centrally distributed ones to run. Asking everyone to delete them by hand hasn't worked.

These scripts are hooks, handlers that Claude Code runs at specific points in a session. An organization's administrator can lock hooks to plugins and managed settings with the `strictPluginOnlyCustomization` managed setting. Once hooks are locked, the hooks in a user's own settings files don't run.

The lock also reaches hooks declared in a skill's frontmatter. A skill keeps those hooks in only three cases: it is a plugin skill, it is a bundled skill, or it sits in the managed settings directory. Any other skill, such as one an engineer keeps in a project, still runs when invoked but has none of its frontmatter hooks.